A session in Claude Managed Agents (beta) is a stateful resource, and its transcript persists until the developer deletes it. This holds for sessions that run an outcome, where the agent iterates toward a result graded against a rubric. When a final evaluation returns `satisfied` and the session transitions to `idle`, the transcript still exists. The session can then continue as a conversation or start a new outcome, and it retains the history of the prior one.